After a team reorganization at a bicycle-sharing company, the platform lead, Declan, reviews the rules in its workload identity setup with Anthropic. One needs changes, and another belongs to a project that has ended.

For the first, Anthropic's beta Organization API offers Update Federation Rule. For the second, it offers Archive Federation Rule. Both are `POST` requests addressed by `federation_rule_id`:

```
POST /v1/organizations/federation_rules/{federation_rule_id}
POST /v1/organizations/federation_rules/{federation_rule_id}/archive
```

The bare path updates the rule, and the path ending in `/archive` archives it, so the suffix decides which action Declan takes. Neither endpoint accepts an Admin API key. He authenticates with an OAuth access token holding the `org:admin` scope, which he can get by running `ant auth login --scope org:admin` or from a workload identity federation rule.